To refresh a certificate, a developer at a flower-delivery service opens `docker-compose.yaml`, swaps out the installer container's startup arguments, runs it, and then puts the old arguments back. The VM connects an order-tracking MCP server to Claude.

The editing is unnecessary. In a Docker Compose deployment of an MCP tunnel on Claude Platform (research preview) with programmatic access, the installer is the `setup` service. Arguments typed after `docker compose run --rm setup` take the place of that service's `command`, which holds the `init` arguments, while its `entrypoint` stays as it is. So this line, run from inside `mcp-tunnel/`:

```bash
docker compose run --rm setup renew-cert --output=dir:/data
```

executes the following in the container:

```bash
/setup renew-cert --output=dir:/data
```

The `init` arguments play no part in that run.